**Do I need to loop over content blocks to count how many pages Claude fetched in a request?**

No, the Claude API reports the count for you. When a Messages API request uses the web fetch tool, the response's `usage` object contains a `server_tool_use` object, and its `web_fetch_requests` field holds the number of web fetches for that request. It sits next to the token counts, `input_tokens` and `output_tokens`:

```json
"usage": {
  "input_tokens": 25039,
  "output_tokens": 931,
  "server_tool_use": {
    "web_fetch_requests": 1
  }
}
```

Here the request made one fetch. Read `usage.server_tool_use.web_fetch_requests` wherever you already log token usage, and you can record both from the same object.